An observability engineer collects telemetry from his team's Claude Code usage. His dashboard shows events for decisions about tool calls, but he wants to see which shell command or which skill each one concerned.

Since Claude Code 2.1.157, `tool_decision` telemetry events include a field named `tool_parameters`. It carries details such as bash commands and the names of MCP tools or skills involved, listed in the changelog as "bash commands, MCP/skill names".

The field depends on an environment variable, which he sets for the Claude Code sessions that he monitors:

```bash
OTEL_LOG_TOOL_DETAILS=1
```

With that variable set on version 2.1.157 or later, his `tool_decision` events include `tool_parameters`, and he can add the field to his dashboard.